# Decision Guide: Table or Chart in a Strip Profile?

The fsi-strip-profile skill, in the investment-banking plugin of Anthropic's anthropics/financial-services repository, gives Claude rules for when a strip profile (a pitch book company profile) should use a table and when it should use a chart.

**Is the profile a single slide?** Present financials as a table, which the skill considers more space-efficient. A chart is allowed only when it takes the table's place, not in addition to it.

**Is the profile several slides long?** Include 2-3 actual PptxGenJS charts. Placeholder divs and static images are never acceptable substitutes.

**What goes in Key Financials?** This bottom-left quadrant of the first page reports revenue, EBITDA, margins, earnings per share (EPS) and free cash flow (FCF), together with valuation: market cap, enterprise value (EV) and multiples. Choose one format, table or chart, and do not use both.

**Is the company public or private?** The answer decides the bottom-right quadrant. A public company gets a one-year stock price chart plus its top shareholders. A private company gets recent developments, or its ownership and M&A history.

**Which chart suits the data?** The skill pairs each kind of data with a chart type:

| Data | Chart |
|---|---|
| Revenue trends over multiple years | Line or column |
| Geographic breakdown | Horizontal bar |
| Product mix | Pie with percentages |
| Financial comparison | Column |
| Daily stock price over one year | Line |

For a public company, two of these rules meet: the stock price history in the bottom-right quadrant is one-year daily data, so it is drawn as a line chart.